Two editors at a publishing house compare notes. One saves a 60 MB file from the asset connector after a single approval prompt. The other never sees a prompt about files and can't save the same one. The likely difference is the version of Claude Desktop on 3P.

Before 19.56994.0, Claude asks no separate question about files it exchanges with a managed MCP server, a connector deployed by an administrator. The files of one call can total up to 100 MB to send and 25 MB to save, so a 60 MB download is over the limit.

Updating the second device to 19.56994.0 or later raises the limit to 500 MB for each saved file. Claude then also asks once before it saves the first file that a server offers for download.